**`az keyvault show` and `az role assignment create` together in Claude CMEK setup**

`az keyvault show` captures the vault's resource ID, and `az role assignment create` then uses it to give Anthropic's service principal access to your customer-managed encryption key (CMEK) for Claude:

```bash
VAULT_ID=$(az keyvault show --name <your-vault-name> --query id -o tsv)

az role assignment create \
  --role "Key Vault Crypto Service Encryption User" \
  --assignee-object-id <sp-object-id> \
  --assignee-principal-type ServicePrincipal \
  --scope "${VAULT_ID}/keys/<your-key-name>"
```

Fill `<sp-object-id>` with the `id` field returned when you created the service principal. The client ID `8635ae1a-3e5d-44e8-a4ed-e0f614466f87` doesn't go there. The other two placeholders take your vault's name and your key's name.